**Q: Where's the delete account button on claude.ai?**

It's in Settings > Account. To get there on the web, go to claude.ai, click your initials or name in the lower left corner, and select "Settings"; you can also navigate directly to Settings > Account. Then click "Delete account" and follow the prompts.

The deletion is permanent, so export your Claude data on web or desktop first if you want to keep it. On a Pro or Max plan, cancel your subscription in Billing settings and wait for it to lapse before deleting. In some scenarios you need to contact Anthropic's support team instead, which your account settings will note.